An analyst preparing a pitch deck notices that a strategy's three-year return looks far better than any other stretch and asks whether it can be the only number on the slide. The SEC compliance checklist in Anthropic's Claude for Financial Advisors plugin (July 2026 snapshot) sets fixed periods among its Marketing Rule checks. Advertised performance of any portfolio or composite, other than a private fund, must include 1-, 5- and 10-year periods. If the portfolio is younger than a required period, its life is used instead. Each period needs equal prominence, and each must end no earlier than the most recent calendar year-end. For a portfolio that has run seven years, the analyst would show one year, five years and the portfolio's life, with none of them emphasized over the others.